The `anthropic-version` header is an optional string on the Claude API's Delete External Key endpoint, the beta organization call that deletes an external key config. Example requests for the direct Claude API, for Claude Platform on AWS and for Google Cloud (Anthropic managed) all include it with the value `2026-10-21`. In curl it is passed like this:

```bash
-H 'anthropic-version: 2026-10-21'
```